**Q: So what happens if Canva says "too many requests" halfway through my posts? Does the canva-creator skill just keep trying?**

It allows one retry. In Anthropic's small-business plugin, the canva-creator skill treats the first `RATE_LIMIT_EXCEEDED` error in a session as a transient spike and tells Claude to wait 60 seconds and retry that one candidate design.

A second hit in the same session, or any `quota_exceeded` or daily-cap error, is handled differently. The skill has Claude stop generating without retrying, report progress to the owner and ask which of three options to take:

- drop to 1 candidate per remaining row
- pause and resume in 60 minutes
- stop and move to captions with what is already generated